**Q: Cottages plugin for Claude: just two tools, right? Which ones?**

Correct. The Claude marketplace listing for Cottages, the plugin for discovering UK holiday cottages, names two tools: `search-cottages` and `send_feedback`. A tool here is a named function that the plugin makes available to Claude. The two names are punctuated differently, since `search-cottages` uses a hyphen while `send_feedback` uses an underscore. The listing gives the tool names only and does not document their parameters.